A tester at a museum's gift-shop project has joined just as payment work begins. Her first questions to the team are what the code will do when something fails and how anyone will check that the finished feature works.

The team is building with the SumUp plugin for Claude, which guides SumUp payment integrations across terminal and online checkout flows. Its marketplace listing states: "Every implementation includes failure handling strategies and validation test plans." The two items match her two questions. Failure handling strategies deal with what happens when things go wrong, and a validation test plan sets out how to check the integration. By the listing's account, both come with any implementation, so she can look for them when a developer asks Claude to help build the shop's SumUp integration.